**Scoping the work: what exactly does my backend own with async tools?**

On the Claude Messages API it owns four duties. It runs the slow work, such as a build. It keeps track of which calls are still running, since the API doesn't report that. It does the waiting, since the API holds no connection open and measures no timeout. And it sends each result when it's ready, following the initial `tool_result` block marked `status: "running"` with a later one that holds the outcome. Your backend also declares the wait tool, which Claude calls when it has nothing else to do, and answers it. If you'd prefer that Anthropic run the tool loop, use async tools in Claude Managed Agents instead.